Requests from a comic-book lettering agent started failing after a one-line change. The developer left the fast model that does the work alone and switched only the stronger model it consults to Claude Opus 5.6.

One thing to check is data retention. The agent uses the advisor tool, a beta Claude Platform feature where an executor model gets guidance from an advisor model mid-generation. Claude Opus 5.6 is a Covered Model, and Covered Models require 30-day data retention unless the organization qualifies to use them with zero data retention. Serving as the advisor doesn't exempt a model from this rule, which is why the tool's zero data retention eligibility comes with a restriction. When the organization or workspace doesn't meet the requirement, the request fails.

If the requirement can't be met, Claude Opus 5.5 (`claude-opus-5-5`) is the substitute. It isn't a Covered Model and can advise the same executors.